Two hazards shape how payables are read for a cash forecast: an aging summary that nets vendor credits and goes negative, and a detail call that overflows when left unconstrained. To avoid both, Claude is told to take the payables total from the A/P line of the balance sheet and to get timing from `qbo_accounting_get_ap_aging_detail`, limiting it by setting `due_before` to the forecast horizon. Rows are bucketed by due date, with credits held separately. This is how the cash-flow-snapshot skill in Anthropic's small-business plugin handles QuickBooks, which also provides receivables aging, recurring costs and the balance sheet.